**Isn't MCP getting a `files/*` set of methods for filesystem access? I read about it a while ago.**

That idea came from SEP-1708, MCP Client-Brokered Filesystem Access, which proposed a `files/*` method family standing beside Resources. The proposal was closed on 23 January 2026. The MCP Filesystems Working Group charter puts a parallel `files/*` primitive out of scope. The group's direction is to broaden the existing Resources primitive with filesystem semantics, so planned features such as listing, writes and metadata reads are being designed as resource operations.